A newly hired programmer at a furniture retailer is diagramming how the product-description generator talks to Claude. Beside the outgoing arrow he writes "no particular edition, just whatever Claude speaks," since the call looks like this:

```python
from anthropic import Anthropic

client = Anthropic()

message = client.messages.create(
    max_tokens=1024,
    messages=[{"role": "user", "content": "Describe an oak bookshelf."}],
    model="claude-opus-5-6",
)
```

The label is wrong. Every request to the Claude API uses an API version, including this one, whose arguments name no version. The Anthropic Python SDK supplies it: requests use the API version that was current when the installed SDK's major version was released. For example, SDK version 2.0.0 is the first to use API version `2026-10-21`. The corrected diagram should show a versioned request and note that the SDK's major version decides which API version applies.